**My Unity build with the Zoom Video SDK has mic and camera permission trouble. My understanding is that I should check the build settings for that platform and then try again on a clean device. Is that right?**

That is correct, and it matches the advice in "Unity Common Issues", the Unity troubleshooting guide in the Zoom plugin from Anthropic's knowledge-work-plugins repository. For platform build permission problems, the guide gives two steps. The first is to confirm the microphone and camera permissions in the build settings for the target platform. The second is to re-test on clean devices, where the permission prompts appear fresh.